Microsoft tokens can be present in Claude for Outlook's local storage even when new Microsoft Graph tokens are being held in memory alone. Tokens that Microsoft's sign-in library wrote there at an earlier time are left in place, and an Amazon Bedrock sign-in still has its tokens saved there, among them a Graph access token carrying the `User.Read` permission. The memory-only handling of new Graph tokens lasts while a member is signed in with an organization that manages the Claude for M365 add-in from the Enterprise Admin Console.